**Two kinds of failure in the browser use tool**

The browser use tool in the Claude API is a client toolset: one `browser_toolset_20260801` entry in `tools` gives Claude member tools such as `navigate` and `left_click`, and your application's executor (the code that drives the browser) runs each call. Failures arise in two places, and they travel in different directions.

A failed browser action goes to Claude. The executor reports it as an ordinary error `tool_result` with four properties: `is_error: true`, text content that says what went wrong, `"toolset_name": "browser"` echoed, and no `browser_state` block (the structured report of tabs and state changes). Claude reads that text and adapts, so detail matters. `Error: Navigation to https://example.com/status timed out after 30 seconds. The page may be unavailable.` offers something to act on, which a bare `Error: navigation failed` does not.

Deliberate refusals use the same channel. An executor that declines a URL scheme can answer `Error: Navigation refused. Only http and https URLs are allowed.`, and one that receives a call for a disabled or unimplemented member can answer `Error: javascript_exec is not enabled in this environment.` Both are `is_error: true` results.

A malformed request goes to your application instead. The API validates the toolset entry and every member `tool_use` and `tool_result` block in the conversation. If any is malformed, it returns an `invalid_request_error` before Claude runs. The same error comes back when the `model` doesn't support `browser_toolset_20260801`.

The two paths meet when an error result is itself badly formed. Attaching a `browser_state` block to an `is_error: true` result, or dropping `toolset_name` from it, turns a report meant for Claude into a request that the API rejects.